The Arctic Frost theme, part of the theme-factory skill in Anthropic's anthropics/skills GitHub repository, has a palette of four named colors, each given as a hex code. Ice Blue is `#d4e4f7`, Steel Blue is `#4a6fa5`, Silver is `#c0c0c0`, and Crisp White is `#fafafa`. The palette belongs to a theme described as cool, crisp and winter-inspired.